To prepare a client briefing, a consultant hops between the apps his team works in, the firm's internal knowledge, and a dozen browser tabs, pasting fragments into Claude as he goes. He would like Claude to work with those sources without all the copying.

Three Claude features cover this ground: Connectors, Enterprise Search, and Research. Together they are for working with your tools, your company's knowledge, and the web. Before relying on them, he should check his plan. Research requires a paid plan, meaning Pro, Max, Ultra, Team, or Enterprise. Enterprise Search requires a Team or Enterprise plan. On Pro, Max, or Ultra, he would have Research but not Enterprise Search. The Claude 101 course on Claude Academy teaches how to connect tools, company knowledge, and the web with all three.